**Q: Which field tells me whether Access Transparency is on for an organization?**

Look for the setting named `access_transparency_enabled` in the Compliance API's effective organization settings, which you get from `GET /v1/compliance/organizations/{organization_id}/settings`. It is a boolean entry in the response's `settings` array:

```json
{
  "name": "access_transparency_enabled",
  "value": true,
  "type": "boolean"
}
```

Access Transparency is one of the settings that report a compliance arrangement with Anthropic. The endpoint normally leaves out settings that an organization's administrators cannot change, but the Access Transparency setting is an exception and is always included, as is the HIPAA compliance setting. Its `value` reports whether the arrangement is in place at the organization level.